**`deliveryStatus` in the `events/subscribe` response**

`deliveryStatus` is an object that an `events/subscribe` response MAY contain when the call refreshes an existing webhook subscription, as defined by the Model Context Protocol Events extension (SEP-3415, created 2026-10-05, Final). It lets the client spot delivery problems with no separate monitoring channel. The object is optional, and a server may leave it out entirely. In a response for a subscription with failures it looks like this:

```json
"deliveryStatus": {
  "active": false,
  "lastDeliveryAt": "2026-02-19T15:45:00Z",
  "lastError": "http_4xx",
  "failedSince": "2026-02-19T15:50:00Z"
}
```